For attribution hygiene in Google Analytics 4 (GA4), a team may want its existing URLs audited and a consistent scheme of UTM campaign tags drafted for acquisition reporting. One skill in the Claude marketplace handles that audit and draft, and it is not intended to change active links automatically. Found in the plugin Google Analytics Skills – Automations.app, the skill is called `ga4-campaign-tagging-audit`.